**Worked Example: Routing a Multi-Part Zoom Request**

A developer using the partner-built Zoom plugin for Claude, found in the anthropics/knowledge-work-plugins repository, writes: "I need to choose scopes for my app, call Zoom's API, receive events and get live transcripts." The plugin's reference "Interview Answer: Routing with zoom-general" describes how to handle such a query.

**Step 1: classify.** The query enters `zoom-general`, the plugin's triage skill, and is classified by product intent, platform and integration pattern.

**Step 2: route to the minimum specialized skills.** Each stated need is matched to its skill:

- Choosing scopes is an auth/scopes matter, which `zoom-oauth` covers.
- Calling the API counts as API operations, handled by `zoom-rest-api`.
- Receiving events is event delivery, routed to `zoom-webhooks` or `zoom-websockets`.
- Getting live transcripts falls under live media/transcripts, the territory of `zoom-rtms`.

Specialized skills that match nothing in the request stay out of the set, since the rule calls for the minimum.

**Step 3: execute in sequence.** The prescribed order is `zoom-general` -> auth -> core product -> events/media. Applied here, triage in `zoom-general` comes first and `zoom-oauth` fills the auth position. The API operations, which are neither auth nor events/media, take the middle position with `zoom-rest-api`. The event skill (`zoom-webhooks` or `zoom-websockets`) and `zoom-rtms` come last, as the events/media stage.